Claude Managed Agents for Amazon Bedrock had early access customers that included Above Security, Ripple, Nomura Research Institute and KnowBe4. At the time of Anthropic's public preview announcement, these companies had been building and testing agents for complex, long-running work, and some of that work involved tasks with approval steps.